**Q: The Python examples put `cache_control` on the `tool_result` block. Where does it go in Go?**

It goes one level deeper, on the content your handler returns. The tool runner in Claude's Go SDK (beta) has no hook for modifying the outer `tool_result` block, so the Python pattern doesn't carry over. The inner content blocks come from your handler, and you can set `cache_control` on them to enable prompt caching for the tool's output:

```go
return anthropic.BetaToolResultBlockParamContentUnion{
	OfText: &anthropic.BetaTextBlockParam{
		Text:         fmt.Sprintf("Found 3 documents matching: %s", input.Query),
		CacheControl: anthropic.NewBetaCacheControlEphemeralParam(),
	},
}, nil
```

This is the return statement of a handler passed to `toolrunner.NewBetaToolFromJSONSchema`, where `input` is the handler's typed argument.